**Would my existing sessions lose async tools if Anthropic withdrew them?**

*We run long-lived Claude Managed Agents sessions with `async_tools`, and since it's a beta I'm planning for the worst. I assume that if the feature stops being offered for new sessions, the ones we already have get downgraded too?*

They don't. Should Anthropic stop offering async tools for new sessions, sessions that already exist keep them.

The effect shows up when you create a session. A request that includes `async_tools` then fails with status 400, error code `async_tools_unsupported`, and a message containing `is not available for this session`. Put your fallback in the creation path: retry without the `async_tools` field, or contact support.